**Questions and answers on the computer use toolset computer_toolset_20260801**

*What is a batch action?*
It is a feature of `computer_toolset_20260801`, a version of Anthropic's computer use tool. With batch actions, several steps return together. Anthropic's example is a click, a type and a screenshot that come back as one turn.

*Why does batching matter for an agent?*
By Anthropic's account, an agent that uses batch actions needs fewer round trips to get the same work done.

*Does zoom need to be switched on?*
No. Zoom is on by default in `computer_toolset_20260801`.

*How are the parts of the toolset adjusted?*
Anthropic calls the parts of the toolset its members, and a developer can configure each member through `configs`.

*Which models can use this toolset?*
At the time of the announcement that the computer use tool was generally available, the toolset was supported on the Claude API with Claude Opus 4.8, Claude Sonnet 5, Claude Opus 5, Claude Mythos 5 and Claude Fable 5.

*What happened to the earlier beta versions?*
Anthropic kept them available for existing integrations when the computer use tool left beta.

*Can an integration upgrade without other changes?*
Anthropic cautioned that it changes more than the version: moving from an earlier beta version to `computer_toolset_20260801` alters the request shape and the tool handling, so an existing integration has both to account for when it upgrades.